**Q: I saw something called FullEnrich in the Claude marketplace. What is it?**

FullEnrich is a plugin listed in the Claude marketplace. Its listing describes it as providing FullEnrich MCP search, enrichment, and CSV/JSON export for AI agents. In practice that means three kinds of work: searching for prospects, enriching them with contact details, and exporting the results in CSV or JSON format. The search and enrichment run through the FullEnrich MCP, the connection the plugin gives an agent to FullEnrich. The plugin also comes with 9 guided skills for tasks such as prospecting, outreach and meeting prep.